Having just published better instructions for handling insider Form 4s, a platform engineer named Owen braces for the chore of editing every analyst agent to point at the new text.

In the research-desk workshop from Anthropic's cwc-workshops repository, built on Claude Managed Agents, he can skip that step. The instructions live in the edgartools Skill, a versioned manual for pulling SEC data that the agents load on demand and that every analyst shares. The workshop's agents reference it this way:

```
version: "latest"
```

Because of that reference, the next analyst session picks up a newly published version of `skills/edgartools/SKILL.md` automatically. Owen publishes the version through the Skills API, then analyzes a ticker from the Scorecards tab, and that new session works from his updated manual.